**Mapping API failures to friendly messages**

*Our demo app has a lookup table keyed on OpenAI's error sentences, which it turns into friendly notices. We're now testing Claude through the OpenAI SDK. Should I extend the table with Claude's sentences?*

Don't key anything on them. Anthropic's OpenAI SDK compatibility layer keeps its error format consistent with the OpenAI API, so code that handles the structure of an error has the same shape to work with. The detailed messages inside are not equivalent to OpenAI's, which means your current table can't be expected to match. Those messages should be used only for logging and debugging. Write them to your logs, read them when a call fails, and drive the app's notices from something other than the wording.